The Foundry resource that you use for Claude in Microsoft Foundry has to be located in an Azure region where your model is available. In the Foundry portal you can select one that exists, create a new one, or create a Foundry project, which produces a resource for you. Note the resource name afterward, since it replaces `{resource}` in endpoints such as `https://{resource}.services.ai.azure.com/anthropic/v1/*`. To restrict network access, add the resource to a private network (Azure Virtual Network).